**Knowing when a long Claude Code task has finished**

Some Claude Code tasks run long enough that you would rather turn to other work than watch for the end. A desktop notification on completion solves this, since it tells you when to come back and look at the result. Getting that alert takes a configuration step on your side: set up a Stop hook in Claude Code to notify you once the long-running task is complete.